**Q: If Claude gets to choose whether to call my tool, do I lose any guarantee that the arguments match my JSON Schema?**

Not if the tool sets `strict: true`. In the Claude API, with `tool_choice` `{"type": "auto"}`, a strict tool's arguments stay schema-valid when `stop_reason` is `tool_use`. Check for that stop reason before running the tool, because other stops can cut the input short.

Strictness covers the arguments only; `auto` still does not promise that a call happens. Pairing `strict: true` with `{"type": "any"}` applies only on models that support forced tool use, such as Claude Fable 5 and Claude Opus 5. Claude Fable 5.1 and 5.2, Claude Mythos 5.1 and 5.2, Claude Opus 5.5 and 5.6, and Claude Sonnet 5.5 and 5.6 reject `any` with a 400.